**Q: I said "come back later" to a few interview questions. My understanding is that Claude stops and checks with me about those before it saves the litigation profile. True?**

Yes. The cold-start-interview skill in the litigation-legal plugin (anthropics/claude-for-legal) tells Claude to summarize what it captured once the interview ends and before any writing. The summary lists the gaps: skipped sections, placeholders left blank, and questions you deferred. Claude also names the most important gap and explains why it matters. It must not proceed to writing the practice profile until you answer. You can fill the gaps right then or leave them as placeholders, and complete them later by running `/litigation-legal:cold-start-interview --redo` or by editing the plugin config directly.